**A colleague told me Claude Code defaults to medium effort. We're on a Team plan. Is that right?**

Your colleague is describing the default from before Claude Code 2.1.94. That release, dated April 7, 2026, raised the default effort level from medium to high for several groups: users with an API key, users on Bedrock, Vertex or Foundry, and Team and Enterprise users. A Team plan falls within that list, so 2.1.94 moved your default to high. If you want a different level, the `/effort` command controls it.